**Is going through Microsoft Entra mandatory for AKS pods that call Claude? The extra hop seems like more than we need.**

It's optional. A pod on Azure Kubernetes Service (AKS) can leave out the Entra exchange and present its Kubernetes-projected service account token directly to Anthropic through Workload Identity Federation. What changes is the issuer you register. On the direct path, the federation issuer in your Anthropic organization is the AKS cluster's OpenID Connect (OIDC) issuer, which signs the projected token, rather than your Entra tenant. This is the Kubernetes flow for the Claude API.

The other option, Entra Workload Identity, registers the tenant instead. There the pod first redeems its projected token for an Entra-issued access token and sends that one to Anthropic.